Copying from her earlier code, a developer of a community garden's watering roster bot tries to swap in newer Slack tokens by passing the container's ID first, just as she did when storing the originals. That order is wrong for this call.

In Claude Managed Agents, a vault holds MCP server credentials, and the Ruby SDK's two beta methods take their IDs differently. `credentials.create` receives the vault ID positionally. `credentials.update`, which rotates a credential (after a token refresh, for example), receives the credential ID positionally and the vault ID as the keyword `vault_id:`.

```ruby
client.beta.vaults.credentials.update(
  credential.id,
  vault_id: vault.id,
  auth: {
    type: "mcp_oauth",
    access_token: "xoxp-new-...",
    expires_at: "2026-05-15T00:00:00Z",
    refresh: {refresh_token: "xoxe-1-new-..."}
  }
)
```

The `auth` hash states the type `"mcp_oauth"` again and supplies the new access token, the new expiry and the new refresh token.